**`allowedWorkspaceFolders` in a move to Claude Enterprise**

`allowedWorkspaceFolders` is a Claude Desktop configuration key that keeps working after an organization moves from a cloud provider, such as Amazon Bedrock, to Claude Enterprise. Most cloud provider keys stop applying at that point, but this one limits which folders the migration brings, and tasks in Claude Enterprise open without any folder outside the list. The rule covers a list set in the policy or profile itself. A list that only a bootstrap server sends has no effect in Claude Enterprise until an administrator copies it into the policy or profile.